A verification step in a pharmacy wholesaler's deploy job compares what Claude should load in Slack before and after a change. Its author planned two separate data models and also intended to fail the job on any unrecognized ID.

One model is enough with the Claude Tag API, a beta for Claude Enterprise organizations. Reading and updating the plugins of a Claude Tag Bundle, which gives Claude tools in Slack, both return this shape:

```json
{
  "type": "bundle_plugins",
  "bundle_id": "capp_011CZkZjLP1cWxj5EtMmdgbq",
  "plugin_ids": ["plugin_01Hq3vX8kZcN2mB7pR4tY9wL"]
}
```

After an update, `plugin_ids` is the new list, so the job can check it directly. An ID in the list doesn't prove that the plugin loads, because entries can include deleted plugins and others that don't load. An update is allowed to send those entries back.